Members of a dairy cooperative ask the co-op's portal things like "How much did our yield vary across these ten collections?" At present Claude suggests a script, a staff member pastes it into a notebook, and the answer goes out by email a day later.

The code execution tool in the Messages API removes that handoff. With the tool in the request, a supported model such as `claude-opus-5-6` first weighs whether running code would help. If it would, Claude works inside a secure, sandboxed container and replies with its results, including any charts, calculations or analysis it generated. The same tool also lets Claude handle files during the conversation.

```python
import anthropic

client = anthropic.Anthropic()

response = client.messages.create(
    model="claude-opus-5-6",
    max_tokens=4096,
    messages=[{
        "role": "user",
        "content": "Compute the mean and standard deviation of these litres: [410, 395, 432, 401, 388, 420, 415, 399, 427, 405]",
    }],
    tools=[{"type": "code_execution_20250825", "name": "code_execution"}],
)
```